A test pod in an unrelated namespace can suddenly connect to the agent API of a moving company's quote estimator. The team's network policy, which limits port 8400 to a few sources, is still in place and unedited.

What changed is the server chart upgrade that turns on the egress gateway (the `cma-egress` proxy) for self-hosted Claude Managed Agents on Kubernetes. It adds a network policy of its own over the servers' pods. That policy closes port 9464, the metrics port, and admits every source on port 8400, the API's port. Network policies add up: one policy that admits a connection is enough to let it through, so the team's limit has no effect.

To keep the limit, set this in `cma-server-values.yaml`:

```yaml
egressGateway:
  ownAPIPortPolicy: true
```

The team's policies must then admit the required sources on port 8400 themselves, including the sandboxes and the dispatcher.